Sending `updated_at[gte]` with a timestamp to `GET /v1/compliance/review/cases` returns the Safety Cases that opened, closed, or got a Safety Notice (a message from Anthropic) since that time. It's the filter to use for incremental polling of the Safety Cases API, Anthropic's beta feature in the Compliance API. A `created_at` filter can't replace it. Such a filter misses a closing or a Safety Notice that arrives after you first read a case, and it can miss a brand-new Safety Case as well.